**An old planning tip that no longer works**

Following a bookmarked blog post, Victor, a platform architect, tries to have Claude Code draft a migration plan in the cloud so he can read it in his browser. The post tells him to type `/ultraplan <prompt>`. That command previously sent a planning task to a cloud session for browser review, but it has been removed from Claude Code.

The replacement is plan mode. Before a large change, Victor runs `/plan` to have Claude write a plan:

```
/plan
```

He also edits his team's internal notes, which still recommended `/ultraplan`, so that they point colleagues to plan mode for planning work.